**Retiring the computer under the desk**

An old desktop in a record shop's back room exists for one purpose: at 5 a.m. its timer launches an agent that checks distributor sites for new vinyl releases and drafts the day's order suggestions. When a cleaner unplugged it, three mornings went by with no suggestions.

The agent already runs on Claude Managed Agents, Anthropic's beta harness on managed infrastructure, and that product has a feature for recurring work. Scheduled deployments run an agent repeatedly on a cron schedule, a timetable of recurring times such as daily or weekly.

The shop's developer already has an agent, meaning the model, system prompt and tools. She sets up a scheduled deployment with a cron schedule for the early-morning run, so the recurrence comes from Managed Agents and the desktop no longer has to trigger anything.